**Q: My understanding is that one chain of dependent steps sets the floor on how fast a month-end close can go. Does Anthropic's close-management skill see it that way too?**

It does, and it calls that chain the critical path. According to the close-management skill in the finance plugin of Anthropic's knowledge-work-plugins repository, "The critical path determines the minimum close duration." The skill gives this as a typical critical path, where AP is accounts payable, AR is accounts receivable and "recs" means reconciliations:

```
Cash/AP/AR entries → Subledger reconciliations → Balance sheet recs →
  Tax provision → Draft financials → Management review → Hard close
```

The chain has seven steps and ends at the hard close, when the financial statements are finalized.